**Where chunking, embeddings and BM25 are taught**

Text chunking strategies, text embeddings and BM25 lexical search are topics for someone building Retrieval Augmented Generation (RAG) with the Claude API. Claude Academy teaches them alongside an introduction to RAG, a lesson on the full RAG flow, another on implementing that flow, and a closing lesson about a multi-index RAG pipeline. To find them, open the course "Building with the Claude API" and go to the module "RAG and Agentic Search".